**Who owns the history in a message thread**

Message threads (beta) let the Claude Messages API hold a conversation briefly, but the authoritative record remains with the application. Save every message in your own copy, Claude's replies as well as your own turns. Write the replay path, which resends the full conversation in a new create request after `thread_not_found`, from the start. No response reports whether the API stored that turn.